A product manager named Lukas is looking at an estimate for adding Zoom meetings to his company's iPad sales app. The engineers propose four separate layers, and he wonders why a single module would not do.

Their plan matches the iOS architecture guide in the Meeting SDK skill of the Zoom plugin, a partner-built Claude plugin in Anthropic's knowledge-work-plugins repository. That guide divides an app into a UIKit/SwiftUI app layer, a meeting orchestration layer, an SDK adapter layer and a backend signature/token service, and it offers three reasons for doing so.

First, the split keeps security-critical logic server-side. Second, it stabilizes delegate/event ordering. Third, it makes upgrade drift easier to isolate. Lukas can weigh the estimate against those three benefits, which are the guide's own claims, and ask his engineers how each one applies to their app.